**Re-checking a hook's policy on every pull request**

To cover changes that a Claude Code `Edit|Write` hook misses, such as shell rewrites, a team can repeat the check in a workflow triggered by `pull_request`. Two steps on `ubuntu-latest` are enough: `actions/checkout@v4`, then the policy script applied to `claims-api/routes/*.py`. The job must also be set as a required check in branch protection. Claude Academy's example calls the job `check-endpoints` and the workflow `API policy`.

```yaml
name: API policy
on: pull_request
jobs:
  check-endpoints:
    runs-on: ubuntu-latest
    steps:
      - uses: actions/checkout@v4
      - run: scripts/check-endpoints.sh claims-api/routes/*.py
```